The Claude Max plan includes a monthly API credit of $100, and the Claude Ultra plan includes one of $200. Both amounts are credits for the Claude Platform, which subscribers use to build Claude into their own apps and agents with the Claude API. An Ultra subscriber therefore has twice the monthly credit of a Max subscriber.